**Keeping tokens issued for other systems out of the exchange**

Every access token from an Okta custom authorization server carries an `aud` claim taken from the audience set on that server. A token whose `aud` points somewhere other than the Claude API should not be convertible into an Anthropic access token. Workload Identity Federation handles this in the federation rule, which states the conditions for accepting a token: enter the same value that the Okta server uses, `https://api.anthropic.com`, and Anthropic refuses tokens minted for any other audience. The setting is `audience` in the rule's `match` block.